**OAuth Client ID Metadata Documents in MCP**

OAuth Client ID Metadata Documents, defined in draft-ietf-oauth-client-id-metadata-document-00, are one of the mechanisms through which a Model Context Protocol (MCP) client obtains a client ID before starting the authorization flow. In version 2026-07-28 of the MCP authorization specification, both authorization servers (which issue access tokens) and MCP clients SHOULD support them. Dynamic Client Registration, by contrast, is only a MAY and is deprecated.